Gabriel builds internal tools for a hospitality group. His Zoom request through Claude fails with a short message that names neither a permission nor a field:

```
-32603 Call handle error
```

He is working with the partner-built Zoom plugin from Anthropic's knowledge-work-plugins repository, whose zoom-mcp runbook gives two likely causes for this Zoom MCP error: required parameters are missing, or the call handling failed on the server side.

The runbook's fix is to re-check the required arguments against the live schema and then retry. The live schema is the definition of the tool's arguments as the running server presents it. Gabriel compares what was sent with what that schema requires, supplies any required argument that was left out, and makes the call again.